On macOS, Claude Code's `claude-cli://` deep link handler launches the terminal from your most recent interactive session. The supported terminals are iTerm2, Ghostty, kitty, Alacritty, WezTerm, and Terminal.app. If a deep link opens in a terminal you don't want, start `claude` once in the one you prefer, and the next deep link will open Claude Code there.